A news publisher's headline-suggestion tool has moved into a fresh workspace, and its Claude traces no longer reach the monitoring dashboard. The forwarding was set up with a hand-picked list of workspaces that predates the move.

That list belongs to the telemetry destination, the Claude Console setting that tells the Claude API where to send OpenTelemetry spans. A destination receives spans only from the workspaces it covers, and the coverage can be changed after creation. Someone with the admin role in the organization does the following:

1. Open the OpenTelemetry settings page at `https://platform.claude.com/settings/opentelemetry`.
2. Make sure the **Workspace** filter shows **All**.
3. Click the destination.
4. Change its **Workspaces** section, here by adding the new workspace to the **Selected** list.
5. Click **Save**.

Choosing **All** in that section would also cover workspaces created later.